`defer_loading: true` marks a tool definition that is safe to append to `tools` in a running Claude API conversation while the tool is unreferenced; a `tool_addition` in an appended system message then announces it. Appending a regular tool instead triggers `tool_set_changed`, the preserved-thinking break in which the tool list ahead of replayed `thinking` blocks differs from before. Typical triggers are a late-connecting plugin or MCP server, a disconnected provider, or a changed permission. Declaring the whole tool set up front avoids the break. Models that reject mid-conversation system messages, such as Claude Sonnet 5, also reject `tool_addition`.